**SpecSheriff: where do the project's rules for the spec live, and when do I load them?**

They are in the `spec` skill. In the SpecSheriff plugin for spec-anchored development, listed in the Claude marketplace, `spec` holds the guidelines that say how the project's specification is kept and how it is implemented. SpecSheriff organizes a specification into nodes, and the listing says to load `spec` before writing or changing a node of the specification. That is one of several cases it names, so editing a node is a trigger for loading the skill but not the only one.